Normal refinement during execution is not the same thing as strategic reprioritization, and each has its own name. The first is a "scope adjustment", while only the second counts as a "roadmap change". Telling them apart is one of the practices for avoiding roadmap whiplash recommended by roadmap-update, the skill for updating, creating and reprioritizing roadmaps in Anthropic's product-management plugin.